A craft brewery runs its fermentation tanks from a handful of control scripts, and the head brewer wants Claude to adjust them. Her question for the developer is simple: if a change is wrong, how do we get the previous version back?

Claude edits those scripts with the text editor tool (`str_replace_based_edit_tool`, type `text_editor_20250728` for Claude 4 and later models). Version `text_editor_20250429`, released on April 29, 2025, removed the `undo_edit` command, and `text_editor_20250728` did not restore it. Recovery comes from the application, which should have its own backup system that copies files before Claude is allowed to edit them. This matters most for important or production code such as the tank scripts.

Placement matters as well: the backup directory belongs outside every directory that Claude can edit. If Claude works in `brewery/scripts/`, the copies go somewhere such as `backups/`, not in a subfolder of `brewery/scripts/`.